**`conversation_id: "conv_42"` on a Messages API call in Ruby**

`conversation_id` gives one Messages API call an OpenTelemetry conversation ID in the Anthropic Ruby SDK. It is nested two hashes deep: inside `open_telemetry:`, which is itself inside `request_options:`. The `request_options:` argument stands next to `model`, `max_tokens` and `messages` in `client.messages.create`.

```ruby
message = client.messages.create(
  model: "claude-opus-5-6",
  max_tokens: 1024,
  messages: [{role: "user", content: "Hello, Claude"}],
  request_options: {open_telemetry: {conversation_id: "conv_42"}}
)
```

The value shown, `"conv_42"`, is a string.